A hotel group's front-desk application is written in C#, while its reservations engine runs on Java. Both are to draft guest welcome messages with Claude through Google Cloud, and the build engineer needs the dependency lines for each.

The Anthropic SDK covers Claude Models on Google Cloud (Google managed) in both languages. The C# application uses `AnthropicVertexClient`, added with one command:

```bash
dotnet add package Anthropic.Vertex
```

The Java engine uses `VertexBackend` and needs two artifacts from group `com.anthropic`, each at version 3.27.0. In Gradle:

```kotlin
implementation("com.anthropic:anthropic-java:3.27.0")
implementation("com.anthropic:anthropic-java-vertex:3.27.0")
```

A Maven build declares the same pair, with `artifactId` values `anthropic-java` and `anthropic-java-vertex`. With either SDK client, authentication uses Application Default Credentials, and the SDK places the model in the endpoint URL.